prior-auth, clinical-trial-protocol and contracts are three skills in the Claude for Healthcare plugin (anthropics/healthcare on GitHub). The prior-auth skill automates payer review of prior authorization (PA) requests. The clinical-trial-protocol skill generates clinical trial protocols for medical devices or drugs. The contracts skill answers a question across a corpus of contract documents and backs the answer with verified citations.